**My `--on-work` script starts an SDK process per work item, and I need that process to exit afterward. `run()` never returns. What should I call?**

Call `handle_item()` (`handleItem()` in TypeScript, `HandleItem()` in Go). On `EnvironmentWorker`, the self-hosted worker helper for Claude Managed Agents (beta), `run()` (Go: `Run()`) continues indefinitely and picks up sessions as they arrive. `handle_item()` takes one work item already claimed by `ant beta:worker poll --on-work` or your own poller, and returns when the worker finishes with that item's session.

It accepts four values:

| Python | TypeScript | Go |
| --- | --- | --- |
| `work_id` | `workId` | `WorkID` |
| `session_id` | `sessionId` | `SessionID` |
| `environment_id` | `environmentId` | `EnvironmentID` |
| `work_secret` | `workSecret` | `WorkSecret` |

Any you omit is read from the matching `ANTHROPIC_*` environment variable. The CLI poller doesn't set `ANTHROPIC_WORK_SECRET`, so you supply that one.